Optimistic concurrency in Claude Managed Agents memory stores (public beta; workspace-scoped collections of text files that persist across sessions) is switched on per call. In the Claude API Python SDK, the caller adds a `precondition` to `client.beta.memory_stores.memories.update` carrying the hash from its own copy of the memory. When the stored hash has moved on, the API answers `409` with `memory_precondition_failed_error`. The caller then fetches the memory again and repeats its edit on the current text.

```python
client.beta.memory_stores.memories.update(
    mem.id,
    memory_store_id=store.id,
    content="CORRECTED: Always use 2-space indentation.",
    precondition={"type": "content_sha256", "content_sha256": mem.content_sha256},
)
```